Not every Zoom endpoint accepts every kind of token, so a failing call can come from a mismatch between the endpoint and the type of app making it. A developer should therefore check that the endpoint actually supports the app type in use. This check is one of three common fix patterns in the Token and Scope Troubleshooting guide of the partner-built Zoom plugin for Claude, alongside adding missing scopes with reauthorization and choosing the correct grant.